# Vibecode: Building Apps from a Phone

Vibecode is a platform that teaches people to design, build, and publish production-ready apps using nothing but their phone. Its users hold a natural conversation with Claude and do not write a single line of code. Anthropic published a Claude Platform customer case study about the company, and that study credits Vibecode with creating the first mobile-native app builder, meaning that development happens 100% in a mobile app, with no desktop computer and no coding knowledge required.

## Why the phone

The company's mission is to democratize mobile app development. The vast majority of people have never written code, and mobile development is even more specialized, so custom software has been unrealistic for many small business owners, creators, and entrepreneurs. Vibecode's approach is to meet these users where they already are.

Both co-founders quoted in the case study explain this in terms of habit. Riley Brown, a co-founder and early adopter of vibecoding, said: "Most SMB owners run their business on their phone. It's most convenient for them to build apps on their phone." CEO and co-founder Ansh Nanda put a figure on it: "For humans, 80% of their attention is on mobile. Building for mobile was obvious."

## Where the idea came from

Vibecode's relationship with Anthropic started with an observation about the web. The founding team watched early Claude models, Sonnet 3.5 through 3.7, generate high-quality web applications. They reasoned that if Claude could build for the web, it should be able to build for mobile too.